**Decision Guide: Does the Automations.app Optimizer Plugin Cover Your Task?**

"SEO & GEO & AEO Optimizer - Automations.app" is a claude.com marketplace plugin with 19 skills. Its stated scope is technical SEO, GEO, AEO and AI search readiness; the three abbreviations commonly mean search engine, generative engine and answer engine optimization. The questions below match link, content and lead tasks to what the plugin's listing claims.

**Are you working on links?** The listing covers two kinds, with a different action for each. Backlinks, meaning links that arrive from other websites, are audited. Internal links, meaning links between a site's own pages, are improved.

**Are you preparing new content?** Content planning and the drafting of article briefs both appear among the listed tasks. A brief is the outline of requirements that precedes an article.

**Do you need short answers with support behind them?** The listing says that the plugin can "write concise, source-backed answers".

**Do you want to gather leads or stay in touch with subscribers?** For this the plugin includes Poptin guidance. According to the listing, it "helps capture leads and follow up with opted-in subscribers". The guidance is marked as optional, so a user whose work is limited to backlinks, internal links, plans, briefs or answers is not required to use it.